**Q: If `mfa_method` is null on a magic link login, that means the user skipped their second factor, right?**

No. A null only says that the second-factor status is not recorded on this event. On the `magic_link_login_succeeded` activity in the Claude Compliance API feed (`GET /v1/compliance/activities`), `mfa_method` gives the second authentication factor performed during the login, if any, and its value is "not_used", "unspecified" or null. Null can occur, for example, when authentication was delegated to an external identity provider and any second factor isn't visible to Anthropic. It can also occur when the event is one step of a multistep login whose MFA (multi-factor authentication) is reported on another activity. The field may be missing entirely on activities recorded before it was introduced.